Two items sit on a setup checklist for a real-estate listing generator that calls the Claude API: connect the company's own encryption key to the workspace, and choose how the workspace retains data. The developer intends to connect the key today and settle retention next month.

The order should be reversed. On Claude Platform, attaching a customer-managed encryption key (CMEK), meaning a key held in your own key management service, also locks that workspace's data retention setting. Attaching can't be undone either, as the key can't be removed or replaced afterward, so detaching it is no route to unlocking the setting.

The developer should first confirm that the workspace's data retention setting is the one the team wants, and only then attach the key.